# Decision guide: Which Claude API Workspaces call fits the situation?

The situations below come up when administering a workspace through the Claude API's beta organization endpoints.

**You want to know what rate limits a workspace has.** Send `GET /v1/organizations/workspaces/{workspace_id}/rate_limits`. This is List Workspace Rate Limits.

**You want to add or remove a rate-limit override.** Use Set Workspace Rate Limits at `POST /v1/organizations/workspaces/{workspace_id}/rate_limits/{rate_limit_id}`. A call acts on one rate-limit group in the workspace, and it can either set overrides or clear them.

**You want to inspect, change or remove one service account's membership.** The path is `/v1/organizations/workspaces/{workspace_id}/service_accounts/{service_account_id}`. Choose `GET` to retrieve the service account workspace member, `POST` to update it or `DELETE` to delete it. All three calls refuse Admin API keys and need an OAuth access token scoped to `org:admin`.

**Your request returned HTTP 409 with `workspace_changed_concurrently`.** A different request changed the Workspace, and yours left one setting as it is. Work through these steps:

1. Look at `field` to learn which setting was left unchanged. It appears in the error's `details`, an object of type `BetaWorkspaceChangedConcurrentlyErrorDetails`.
2. Read the error's `message`, which states which of your request's other changes are in place.
3. Read the Workspace. Get Workspace is the call for this:

   ```
   GET /v1/organizations/workspaces/{workspace_id}
   ```

4. Send the request again if you still want the change.